The Padlet connector for Claude handles discussion and sharing on padlets, Padlet's collaborative boards. For discussion, users can comment on posts and moderate the conversation on a board. For sharing, the connector's Claude marketplace listing says users can manage settings by modifying permissions, passwords, collaborators, and email invitations.